**Q: I connected our OAuth authorization server in Claude Tag and made a new bundle for it in the same dialog. Why can't Claude reach our APIs in any Slack channel?**

Most likely the bundle hasn't been applied anywhere yet. Claude Tag uses an authorization server connection only in the channels where the connection's access bundle applies. A bundle created inside the **Connect an authorization server** dialog starts out applying nowhere, so Claude has no channel in which it can use the connection until an admin chooses places for that bundle. Pick those places where you manage federated connections, on the Connectors tab. Even where the bundle applies, use of the connection stays subject to Claude Tag's limits for channels with guests and for Slack Connect channels.